Showing and removing a peer's video in a Zoom Video SDK for Web app happens in response to an event. If the payload's `action` is `'Start'`, the app attaches that `userId` at `VideoQuality.Video_360P` and adds the resulting element to its container; otherwise it detaches the user's video. The Zoom plugin's singleton hierarchy guide calls this event-driven video rendering, and the event it listens for is `peer-video-state-change`.

```javascript
client.on('peer-video-state-change', async (payload) => {
  const { action, userId } = payload;
  if (action === 'Start') {
    const element = await stream.attachVideo(userId, VideoQuality.Video_360P);
    container.appendChild(element);
  } else {
    await stream.detachVideo(userId);
  }
});
```